Claude sometimes seems unaware of model-specific guidance on the first prompt after a model switch in Claude Code, then has it on the second. A slow hook explains this pattern. Claude Code waits at most five seconds after the user submits the next prompt; past that point the request goes out without the hook's output, which is deferred to the following request. This rule governs the `PostModelSwitch` hook event, available from Claude Code v2.1.251, whose output is otherwise delivered with the first request after the switch.